Claude Approvals (beta), Claude Security scans (beta), Code Review (research preview), and smart reports are among the features that Anthropic runs for an organization using model calls of their own. Those calls aren't governed requests under Inference hooks, the Claude Enterprise allow-or-deny check, so they aren't sent to the organization's AI security server endpoint. The organization sees their results but not their transcripts.